**Q: I hit the 5-hour limit in a Code session in Claude Desktop, walked away, and came back to find it had picked up again by itself. I never turned that on. Why?**

That is auto-continue, and its default changed. Claude Desktop v1.32352.0 (2026-08-17) turned it on by default for Code sessions, so sessions left open resumed when the 5-hour usage limit reset. You didn't need to opt in.

To stop it, uncheck "Auto-continue when limits reset" in the limit banner. That choice turns auto-continue off for your account, not just for the session you are looking at.